`WeatherService` in the following Java code stands for any class an application already has, such as a database client or an API wrapper. With the beta tool runner in the Claude API's Java SDK, which executes tools when Claude calls them, the instance is created first and then referenced inside the lambda given to `BetaRunnableTool.of`. `GetWeather` is the annotated input class, and its public `location` and `unit` fields carry the parsed input.

```java
WeatherService weatherService = new WeatherService();

BetaRunnableTool getWeather = BetaRunnableTool.of(
    GetWeather.class,
    input -> BetaToolResultBlockParam.Content.ofString(
        weatherService.currentWeather(input.location, input.unit)));
```